**Can I treat Anthropic's Compliance API Activity Feed as exactly-once and just append every page to my table?**

No. Treat the Activity Feed (`GET /v1/compliance/activities`) as at-least-once. If you paginate correctly, every activity reaches you one or more times. The repeats come from retries: when a run fails partway and you retry, the feed can hand back activities that you have already written.

Use the activity's `id` field as the deduplication key, and skip any record whose `id` is already in your store:

```text
for activity in page.data:
  if not already_stored(activity.id):
    store(activity)
```

A unique constraint on `id` in your database achieves the same result.